**How many Owners should our nonprofit's Claude account have, and where do I see who they are?**

Keep it to one or two named people. On Claude Team and Enterprise plans, open Organization settings > Members to see which role each person holds. Owner is the role that can change the organization settings enforcing your AI use policy, such as connectors, project sharing and memory; an Admin can invite and remove people but can't change those settings. Anthropic's guidance for nonprofits is that one of your Owners should also be the policy owner, the person named in the AI use policy whom staff ask about higher-stakes uses. Enterprise plans can additionally create custom roles.